**Q: Each of my plugin's slash commands passes its own tests. What's left once they have to work with everything else in the plugin?**

That is the job of Level 7, Integration Testing, in the testing-strategies reference from the command-development skill in Anthropic's plugin-dev plugin for Claude Code. It lists four checks. Commands should work with the plugin's other components. They should interact correctly with one another. State management should hold up across separate invocations. Workflow commands should execute in sequence. The reference turns these checks into three scenarios: a command paired with a hook, a sequence of commands, and a command that uses MCP tools.